To stop Claude from moving a flagged Claude Opus 5.6, Opus 5.5, or Opus 5 request to a less capable model on its own, a user changes one setting, and may do so at any time. The user opens **Config > MODEL & OUTPUT** in Claude Code, or **Settings > Capabilities** in Claude, and turns off the option named **Switch models when a message is flagged**. That disables automatic model switching, which otherwise stays enabled by default.